Fatima, a wedding planner on Claude Pro, has agreed to let her chats help improve Claude. To tidy up after herself she has been rereading old conversations, and she wonders whether Anthropic does anything on its side about sensitive details, either in what goes in or in what Claude later says.

Anthropic describes measures at both ends for its consumer products such as Claude Free, Pro and Max. On the data side, it uses tools and processes derived from its work on privacy-preserving analysis tools to filter or obfuscate sensitive data, that is, to remove it or mask it. On the output side, Anthropic's research in post-training techniques helps to minimize the amount of personal data included in Claude's outputs. The stated aim there is to minimize, and Anthropic still encourages users like Fatima not to use its products to process personal data.